**Plain cURL request to Claude on a Bedrock global endpoint**

*Asked by an experienced backend developer:* No SDK, just cURL. I expected a `model` field in the JSON. What does an InvokeModel call to Claude Opus 5.6 with global routing look like on Amazon Bedrock?

**Answer:** The model ID belongs in the URL path, where the `global.` prefix selects dynamic routing for maximum availability. The JSON body carries `anthropic_version`, `max_tokens` and `messages`. Set your three AWS credential variables, then run:

```bash
curl https://bedrock-runtime.us-west-2.amazonaws.com/model/global.anthropic.claude-opus-5-6/invoke \
  --aws-sigv4 "aws:amz:us-west-2:bedrock" \
  -u "$AWS_ACCESS_KEY_ID:$AWS_SECRET_ACCESS_KEY" \
  -H "x-amz-security-token: $AWS_SESSION_TOKEN" \
  -H "content-type: application/json" \
  -d '{
    "anthropic_version": "bedrock-2023-05-31",
    "max_tokens": 1024,
    "messages": [{"role": "user", "content": "Hello, world"}]
  }'
```

The access key and secret go in `-u`, and the session token travels in the `x-amz-security-token` header. The region `us-west-2` appears in both the hostname and the `--aws-sigv4` value.